**Claude made the tool call, so its output goes in the same assistant message, correct?**

The two blocks live in different messages. In Claude Messages API tool use, the `tool_use` block (Claude's request to run a tool) is part of an `assistant` message, and the `tool_result` block (your tool's output) goes in the `user` message that follows. Each sits in its message's `content` array:

```json
{"role": "assistant", "content": [
  {"type": "text", "text": "Let me check the weather."},
  {"type": "tool_use", "id": "toolu_abc123", "name": "get_weather", "input": {"location": "Paris"}}
]},
{"role": "user", "content": [
  {"type": "tool_result", "tool_use_id": "toolu_abc123", "content": "72°F and sunny"}
]}
```

There are two levels of `content` in that `user` message. The outer one is the array of blocks, and the inner one belongs to the `tool_result` and can be a plain string such as `"72°F and sunny"`.